**Freeing the terminal while Claude finishes**

Jonas has refactored a parser with Claude Code and needs his terminal for other commands. His habit is to open a second window and leave the first one sitting there until the tests pass.

The `/background` command, alias `/bg`, moves the current conversation into a background session, which keeps running with no terminal attached. It accepts an optional prompt as one more instruction:

```text
/bg run the test suite and fix any failures
```

If Claude is in the middle of responding when Jonas runs it, the response continues in the background session. He can check on it later in agent view, the research preview screen opened with `claude agents`. One exception applies: while a `/ship` or `/steward` watch is on, `/bg` leaves the session in the foreground and prints the reason.